**Q: I'm new to the Anthropic Terraform provider and would love to show when each person joined our org. Does the user data source have a join date, and what format would it come in?**

It does. The `anthropic_organization_user` data source in the Anthropic Terraform provider has a read-only attribute called `added_at`, which indicates when the User joined the Organization. Its type is String, and the value is an RFC 3339 datetime string. You can expose it through an output:

```hcl
data "anthropic_organization_user" "member" {
  user_id = var.user_id
}

output "joined" {
  value = data.anthropic_organization_user.member.added_at
}
```

Because `added_at` is read-only, it is read from the User's record and isn't something you configure. The provider is in public beta, so breaking changes may require configuration updates.